**`client.beta.sessions.events.send_`**

`client.beta.sessions.events.send_` is the Anthropic Ruby SDK method that sends session events to the Claude API. Its name ends in an underscore, which is part of the identifier and has to be typed. The method is reached through the client's `beta` namespace, followed by `sessions` and `events`, where `client` is an `Anthropic::Client` instance.